The manager of a remote design team had colleagues in Tokyo, Toronto, Miami and Cape Town. Before posting about a Claude prize drawing in the team chat in May 2025, she wanted to know which of them could take part.

Residence decided that for the Claude 4 Invite Sweepstakes, Anthropic's referral promotion from May 22 to June 4, 2025. It was open to residents of the United States (excluding Florida, New York and Rhode Island), Argentina, Austria, Barbados, Bermuda, France, Germany, Ireland, Japan, Latvia, New Zealand, Serbia, South Africa, South Korea, Switzerland and the United Kingdom, and it was void where prohibited. Her Tokyo and Cape Town colleagues met the residence condition. The one in Miami did not, because Florida was excluded, and Canada was not on the list. Participants also needed a registered Claude.ai account and had to be at least 18.